**Q: We get scattered alerts that might all be one attacker. Does Doppel have anything that connects them?**

Doppel offers a capability called Threat Intelligence for this purpose. According to Doppel's Claude Marketplace listing, Threat Intelligence links isolated signals into a single campaign, which gives a business a full picture of the attacks targeting it. The listing adds a second step: the business uses that intelligence to strengthen its defenses. Doppel is a social engineering defense platform powered by Claude, and the listing presents Threat Intelligence together with Digital Risk Protection, Email Security, and Human Risk Management as the things customers can do with it.